`AnthropicClient` in the Claude C# SDK offers JSON outputs, replies from Claude that follow a schema, through `Messages.Create<T>()`. The type argument is a plain class or record. The SDK derives the JSON schema from it and transforms that schema, so `MessageCreateParams` holds only the model, the token limit and the messages.

```csharp
using Anthropic;
using Anthropic.Models.Messages;
using Anthropic.Services;

var client = new AnthropicClient();

var response = await client.Messages.Create<ContactInfo>(new MessageCreateParams
{
    Model = Model.ClaudeOpus5_6,
    MaxTokens = 1024,
    Messages = [new UserMessageParam { Content = "Extract the contact: Ivy Chen (ivy@example.com)." }],
});

public record ContactInfo
{
    public string Name { get; set; } = "";
    public string Email { get; set; } = "";
}
```